After an application finishes the tools that Claude requested in one turn, Claude needs to know which output belongs to which call. The application sends one answer per `tool_use` block, collects every answer in the next user message, and labels each with its call's ID. How the calls were scheduled makes no difference to this. In the Claude API the answers are `tool_result` blocks, and the label is `tool_use_id`.

```json
{
  "role": "user",
  "content": [
    {"type": "tool_result", "tool_use_id": "toolu_01", "content": "5:30 PM EST"},
    {"type": "tool_result", "tool_use_id": "toolu_02", "content": "New York: 45°F, clear skies"}
  ]
}
```